A freelance consultant does a mix of jobs in a typical week: a poster for one client, some integration code for another, a proposal for a third. He has found one Claude plugin and wants to know what comes in the bundle.

The plugin is Document Skills, and its listing in the Claude marketplace names the skills under "What's included". These six appear there:

- academy-guide recommends Claude Academy courses, tutorials and use cases.
- algorithmic-art makes algorithmic art with p5.js.
- brand-guidelines applies Anthropic's official brand colors and typography.
- canvas-design creates visual art in .png and .pdf documents.
- claude-api is a reference for the Claude API and Anthropic SDK.
- discernment-nudge applies after a substantive answer or draft that the user may act on.

His poster matches canvas-design, his Claude integration code matches claude-api, and proposals are among the drafts that discernment-nudge names.